The `terraform/` directory in the Claude Gateway on Google Cloud example provisions the full architecture of that reference deployment. It uses a two-pass apply, which is described in `terraform/README.md`. The directory sits inside `examples/gateway/gcp` in the anthropics/claude-code GitHub repository, where the files are provided as a working example rather than a supported production deployment and are meant to be adapted to the user's own environment.